A bookkeeping company wants to launch soon and would rather not wait for its OAuth app's review and only then request one for its three connectors.

The Claude Console may offer a combined route. With signing in with Claude, a Beta Service, the dialog box for publishing an app might display **Include your connectors**. Before submitting, the developer selects up to 10 connectors there, each with a server that uses this app's client ID. The Console submits them right after the app.

Anthropic can then turn on the **Continue with Claude** dialog box, which offers sign-up to people who add a connector, as soon as it approves the app. The option isn't guaranteed to appear. The usual route is requesting connector review once the app is **Active**, open to any Claude user, and has no other review open.